`uniqueId` is the field of a Google service account that holds its numeric unique ID, and that number is what an Anthropic federation rule expects in the `sub` claim. Federation rules are part of Workload Identity Federation (WIF), which lets a Google Cloud workload obtain Claude API access tokens. The gcloud CLI prints the field on its own with the command below. Replace the example address with the email of the service account attached to your workload.

```bash
gcloud iam service-accounts describe inference-worker@my-project.iam.gserviceaccount.com --format='value(uniqueId)'
```